**My manager wants a short list of what we gain, security-wise, from turning on Tenant Restrictions for Claude. What do I tell her?**

There are four benefits to report. Tenant Restrictions, available to members of Enterprise plans and Console organizations, allow only approved Claude organizations to be reached from a corporate network.

The first benefit is data loss prevention, since personal account usage is blocked from corporate networks. The second is compliance, through enforcement of data residency and access policies. Shadow IT control is the third: the feature prevents unauthorized Claude usage. The last is an audit trail, which gives complete visibility into access attempts.

The feature works through the `anthropic-allowed-org-ids` header, which your network proxy injects into requests to Claude and Anthropic validates.